`anthropic.APIStatusError` handles the remaining API errors in the Anthropic Python SDK's error-handling pattern, placed after specific exceptions such as `BadRequestError` and `RateLimitError`. Its `status_code` separates two cases: 500 or above is a server error to retry later, and for anything else `e.message` describes the error.

```python
try:
    response = client.messages.create(...)
except anthropic.BadRequestError as e:
    print(f"Bad request: {e.message}")
except anthropic.APIStatusError as e:
    if e.status_code >= 500:
        print(f"Server error ({e.status_code}). Retry later.")
    else:
        print(f"API error: {e.message}")
```